**Q: How much clock tolerance does the Claude API allow on federated JWTs?**

Thirty seconds. When a workload exchanges its identity provider's JWT through Workload Identity Federation (WIF), Anthropic checks three time claims: `exp` (expiry) must be in the future, while `nbf` (not before) and `iat` (issued at) must be in the past. All three are judged within a 30-second skew window. Drift in the workload host's clock can make Anthropic reject a token that is valid in every other respect, and the response is the usual `401` `authentication_error` with `Authentication failed`. If `exp` has already passed, also confirm that the identity provider is projecting a fresh token and that the SDK is rereading the token file.